**Q: I came across a file called content_rewrite.md in Anthropic's small-business plugin. What is it for?**

It is the content rewrite reference of the seo-ai-visibility skill, one of the skills in Anthropic's small-business plugin. The file lives in the anthropics/knowledge-work-plugins GitHub repository at `small-business/skills/seo-ai-visibility/reference/content_rewrite.md`. It explains how to write web pages that do two jobs: they read well to a customer, and they quote accurately when a machine reads them. The guide takes the position that these goals rarely conflict, saying they "are the same thing more often than the SEO industry admits." Its topics include page structure, quotable passages, titles and meta descriptions, question pages, location pages, confirming facts with the owner, and page length.